One permanent action cuts off key access to a Claude Platform workspace: all Developer API keys created for it become archived in a matter of seconds, and organization-scoped keys can't operate there afterward. That action is archiving, and it can't be undone. In the Anthropic Python SDK, with Admin API credentials, pass the `wrkspc_` ID positionally to `client.organization.workspaces.archive`, which returns the workspace along with its `archived_at` value.

```python
import anthropic

client = anthropic.Anthropic()
archived = client.organization.workspaces.archive("wrkspc_01JwQvzr7rXLA5AGx3HKfFUJ")
print(archived.id, archived.archived_at)
```